`client.beta.agents.update` has a conditional and an unconditional form in the Python SDK for Claude Managed Agents (beta). Passing `version=agent.version` makes the change apply only while the agent is still at that version. Leaving `version` out applies it regardless of the current version. In both forms the returned agent's `version` attribute gives the new version.

```python
updated_agent = client.beta.agents.update(
    agent.id,
    version=agent.version,
    system="You are a helpful coding agent. Always write tests.",
)

unconditional_agent = client.beta.agents.update(
    agent.id,
    description="Writes and reviews code.",
)
```